**`set_mode(mode_on)` only changes flags**

`set_mode(mode_on)`, a method of the `ModeAgent` class in Anthropic's Python orchestration mode example (Claude API, `claude-opus-5-6`), makes no request. It records the desired state of the fan-out mode, and the resulting mid-conversation system message, a feature that requires model and platform support, rides along with the following user turn. Turning the mode off sets `_exit_pending` only when `_mode_announced` shows the model was already told the mode was active. Turning it on clears that flag.

```python
def set_mode(self, mode_on: bool) -> None:
    if mode_on == self.mode_on:
        return
    if not mode_on:
        if self._mode_announced:
            self._exit_pending = True
    else:
        self._exit_pending = False
    self.mode_on = mode_on
```